**Worked example: checking an iOS layout fix in Claude Desktop's Code tab**

A developer is correcting a clipped button in an iPhone app and wants to stay in one Claude Code session in Claude Desktop. The features she relies on arrived in two July 2026 releases.

She starts with a screenshot of the bug staged in the composer, the box where messages are written. Screenshot annotation was added to the Code composer in v1.24012.0 (2026-07-21). She clicks the staged image, opens the pencil, and circles the button. Pen, shapes, text and colors were all offered for drawing before the message is sent.

Her message asks Claude Code to fix the layout and confirm the result. The same release brought iOS Simulator support, which let Claude Code build the iOS app, launch the simulator and verify the outcome without leaving the session. Once the agent launches the app in the simulator, an iOS Simulator button appears in the session titlebar, so a closed pane is one click from reopening.

While the work runs, she queues two follow-up messages. Version v1.22209.0 (2026-07-16) gave each queued message its own actions: Edit in composer, Send now and Remove, with right-click support. She picks Edit in composer to reword the first message and Remove to drop the second.

That earlier release also let project owners remove members from a shared project and copy an invite link from the members dialog. She owns this project, so she copies the link for a colleague.

At the end of the day she opens settings and uses Pause Project, added in v1.24012.0. It pauses the project's coordinator and the spawning of new sessions, and a Resume banner shows above the composer.